Staff at a school district keep asking in chat whether the student-schedule system has been connected to Claude yet. One administrator sent another a link to enter the login, and a developer wants a small status board showing where each request stands.

Claude Tag supports this through setup links in claude.ai, where a person submits a credential for approval. While the Compliance API is on, the Activity Feed also records an event at each step (the Claude Tag API is in beta for Claude Enterprise organizations only):

```python
STATUS = {
    "ccr_agent_proxy_provisioning_link_submitted": "Submitted",
    "ccr_agent_proxy_provisioning_link_enabled": "Approved",
    "ccr_agent_proxy_provisioning_credential_rejected": "Rejected",
}
```

Copy the names carefully. Approval is logged as `link_enabled`, and the rejection event uses `credential_rejected` rather than a `link_` form, so a filter on `provisioning_link_` alone would drop rejections.